Porting a prompt-size check from a Python prototype to a TypeScript service, a developer on a concert-ticket resale app renamed everything to camelCase, the result field included. Only half of that renaming matches the Anthropic TypeScript SDK.

The method that calls the Claude API's `count_tokens` endpoint does change its spelling: Python's `client.messages.count_tokens` becomes `client.messages.countTokens` in TypeScript, and it is awaited. The field holding the count keeps its underscore and is read as `.input_tokens`.

```typescript
const resp = await client.messages.countTokens({model, messages});
console.log(resp.input_tokens);
```

Here `client` is the SDK client, `messages` holds a `user` message whose `content` is the text being measured, and `model` is the ID that inference will run on, such as `claude-opus-5-6`, because token counts are model-specific. A local package like `gpt-tokenizer` would give a wrong figure for Claude.